**A 5% loss accepted for the sake of comparison**

About 5% of the lines filed to the busiest entity page lose content when several agents write directly to the same wiki pages and occasionally overwrite one another. The trade is deliberate: when numbers drawn from separate documents sit on one page, agents are able to flag where they disagree. This is the stated position of the authors of the knowledge-wiki quickstart, a Claude Managed Agents project in anthropics/claude-quickstarts that by default reads with Claude Haiku 5.5 and leads with Claude Sonnet 5.5.